**I assumed Claude Code runs the same fixed pipeline on every request. Will a simple question about my repo kick off edits and test runs?**

There is no fixed pipeline. Claude Code works in an agentic loop of three phases (gather context, take action, verify results), and that loop adapts to what you ask. A question about your codebase might need nothing beyond context gathering. A bug fix is different: it cycles through all three phases repeatedly. A refactor might involve extensive verification.

Claude decides what each step requires from what the previous step taught it. That lets it chain dozens of actions together and correct its course as it goes.